Every morning Sofia, a freelance developer, copies yesterday's notes into her assistant script because it starts each launch knowing nothing of the previous one. She wants a worked example of an agent that carries information forward.

Stage 3, the last stage of the guided demo in Anthropic's Agent SDK workshop (`anthropics/agent-sdk-workshop`, folder `01-guided-demo`), covers exactly this. Its switch is `ENABLE_MEMORY`, which lets the agent remember between runs. Once Sofia has worked through the tools and sub-agent stages, she turns it on in `config.py` and runs `./workshop demo` from the repository root. The implementation lives in `memory.py` and has two parts: a memory tool and a context-injection hook. That Python file is there to peek at during Stage 3, while edits stay in `config.py`.